If Claude Code is turning away inbound cross-session messages and showing the developer a warning, the organization's deployed managed settings may contain an unreadable value. Claude Code substitutes the most restrictive option, `refuse`, whenever the managed key `crossSessionInbound` is present but invalid. The refusal of incoming messages lasts until an administrator replaces the bad value with a valid one.